**Q: My Claude Code workspace is trusted, and I pulled in another folder with `--add-dir`. Its agent files define inline MCP servers that never connect. Doesn't the workspace trust carry over?**

Not when the added directory lies outside your trusted workspace's repository. Agent files in that directory's `.claude/agents/` don't inherit the workspace's trust, so the directory needs a trust entry of its own before Claude Code will load their inline MCP servers. Until it has one, every inline server in those agent files is skipped, and the debug log shows the `projects["<path>"].hasTrustDialogAccepted` key for `~/.claude.json`. Versions before v2.1.238 loaded such servers without checking trust.